Pelanor did not stay on the model it first chose. After Claude 3 Opus came out ahead in its evaluation of AI models, the company continued to adopt Anthropic's most advanced releases, including Claude 4 Opus, according to Anthropic's case study. The stated reason was to stay ahead as Pelanor's FinOps platform, which helps enterprises understand their cloud spending, scaled.